After trimming the member list of a logistics firm's Claude Enterprise organization, an office administrator named Hollis tells his manager that the former members' chats are gone for good. The firm is winding down the plan after a move to Claude Desktop on 3P, where its own cloud provider runs inference.

Hollis has the effect of removal half right. Users removed from a Claude Enterprise organization lose access immediately, but removal doesn't delete their account or their data. That data is still included in the Primary Owner's exports, for instance. If the firm wants a removed user's data deleted, the request goes to Anthropic Support. Shortening the custom data retention period is not a complete substitute, since it doesn't cover the memory of users who have already been removed.